**Q: Some deployments in my `anthropic_beta_deployments` results show a null `schedule`. I take that to mean they only run when triggered by hand. Am I reading it properly?**

You are. In this data source of the Anthropic Terraform provider, `schedule` is a Claude Managed Agents deployment's recurring cron schedule. Its presence enables scheduled execution, and null means the deployment is manual-only. When a schedule is there, the cron variant also includes computed timestamps: the next fire times and the last run. These show when a scheduled deployment is next due to fire and when it last ran. Like the other attributes of an `items` entry, `schedule` is read-only in this data source.